Building inspectors design their own checklists in a Rust field-reporting tool, so the shape of each result is known only at runtime. No struct can be written ahead of time to receive Claude's answer.

That case suits structured outputs with a raw JSON schema: the schema goes out with the request, and Claude's reply follows it. In the Claude Rust SDK, the response from `client.messages().create(params).await?` has a `parse_output()` method that yields the structured result and can be followed by `?`. Annotating the variable as `serde_json::Value` produces generic JSON, so no matching Rust type is needed.

```rust
use serde_json::Value;

let response = client.messages().create(params).await?;
let checklist: Value = response.parse_output()?;
println!("{checklist:#}");
```

Here `params` is a `MessageCreateParams` whose output config carries the schema as a `JsonOutputFormat`. The code that generates each schema must set `additionalProperties` to `false` on every object.